**Where citable text goes in a Claude API request**

A developer using citations in the Claude Messages API has to separate two kinds of text: passages that answers should point back to, and background that the model should read without citing. Anything meant to be cited belongs in the `source` content of a `document` block, because citations are drawn from that text alone. Background can go in `title` or `context`, two optional fields on the same block. The model receives both, yet their text never serves as the cited passage.